`CLIConnectionError` is the exception that the Python Agent SDK (package `claude-agent-sdk`) raises when its connection to Claude Code fails. It inherits from `ClaudeSDKError`, the base class for every error the SDK defines, so a handler written as `except ClaudeSDKError` catches it along with all other SDK errors. Catch `CLIConnectionError` by name when connection failures need their own handling.

```python
class CLIConnectionError(ClaudeSDKError):
    """Failed to connect to Claude Code."""
```